Suppose an application calling the Claude Messages API rewrites an earlier turn of a conversation before sending the next request, keeping `model`, `system` and `tools` the same. The `messages` array then differs from the previous request's in an earlier entry, which is different from simply appending new entries at the end. Prompt cache diagnostics label this situation `messages_changed`, reported as the `type` of `diagnostics.cache_miss_reason` in the response and measured against the request that `diagnostics.previous_message_id` identifies.